Newly responsible for an SDK in the Model Context Protocol (MCP) project, Rafael has been holding every small choice until someone more senior signs off. His review queue keeps growing, and he suspects that he is being too cautious.

His role is Maintainer. MCP Maintainers steward a specific area, such as an SDK, the documentation or a Working Group, which is a group that develops concrete solutions. They make decisions for their own area independently, so Rafael can settle SDK questions himself. When a matter needs it, he escalates to the Core Maintainers, who steer the specification and the overall direction of the project and who can veto Maintainer decisions by majority vote. The access matches the scope: Maintainers have write access to their respective repositories, which for Rafael means the repository of his SDK.